Seventeen tool names appear on one Claude marketplace page about analyzing spend and handling expenses, bills and approvals. Alphabetically, they are:

```
clear_table
execute_query
get_current_user
get_ramp_categories
load_cards
load_departments
load_entities
load_limits
load_locations
load_memos
load_purchase_orders
load_spend_export
load_spend_exports
load_spend_programs
load_users
load_vendors
submit_feedback
```

The page that names these 17 tools is the listing for Ramp, found at claude.com/marketplace/plugins/ramp.